**Q: I moved a batch of projects from standalone Claude Design, only some arrived, and I already closed the results screen. Where did the others go?**

Projects with files in the way stay in the standalone version while the rest move to Claude. The results list them under "Can move without some files." To find them again after closing the results, look for the notice about projects that didn't move. It appears on the Artifacts page in Claude and on the standalone version's home page, with a button such as "Review 3 projects."

To keep the files, open each project in the standalone version and fix them first, which requires a paid plan. Otherwise, check which projects are selected and click "Move without those files." Files left behind can't be moved later.